`missing_register` and `ambiguous_register` are the two registers on the intake form in the claude-for-manufacturing plugin. The first lists fields that the customer never stated. Each of its entries requires `line_no` (an integer or null), `field`, `why_it_matters` and `should_have_come_from`. The second lists fields stated more than once, differently. Its entries require `line_no` (integer or null), `field`, `values_found` and `why_it_matters`, where `values_found` is a list of objects giving each value with its `source_ref`.